**Q: New to evals. I compare Claude's reply to my expected string, and `4.0` fails when I expected `4`. Do I just accept those failures?**

No, that is your grader being too rigid, and it's worth fixing. Exact-match and substring graders, which score by comparing text, can reject correct answers over surface differences. The ones to check for are:

- whitespace and casing
- number format, like your `4` vs `4.0`
- markdown fences around the answer
- units
- thousands separators
- a sentence wrapped around the answer

There are two fixes. You can normalise both sides, putting the model's output and the expected answer through the same cleanup before comparing them. Or you can accept a small set of equivalent forms for each answer, so that `4` and `4.0` both pass.